**I sent `"scope": "tickets:read"`, yet the created credential came back with `scope` as `null`. Ignore it, or is something wrong?**

Don't ignore it. Delete that credential and add it again. In self-hosted Claude Managed Agents, a `wag` credential is what gives an agent access through a workload authorization grant (beta), and reading the create response is part of the setup. If a scope or a tenant that you sent is absent from the response or is `null`, the credential has to be recreated.

When you add it again with the `ant` CLI, pass `auth` in the `--auth` flag, since some releases drop `scope` from standard input without an error. Then inspect the new response the same way.